A `user.message` event sent while scripts are open in a Claude Managed Agents session with async tools (beta) has no fixed response time. The agent can read the message and respond before its scripts end, or it can read the message later. Its reply might not come until one of the scripts gives output. A client that forwards a user's question during a running deploy should therefore allow for a delay between the event and the answer.